Sometimes Anthropic's directory can't fetch a plugin's commit, or a scan finishes with no result. Open the plugin's page in the developer portal at claude.ai/directory/manage to learn which situation you're in: either the directory will retry by itself, or the repository has a problem that you need to correct. Once you've made a correction, start a fresh scan from that page by selecting **Check for new commits**.